With the private link to a bakery wholesaler's recipe server running, its developer wonders where in the Claude Console the server gets handed to an agent. For an MCP tunnel (research preview on Claude Platform), a tunneled MCP server is attached while creating a Claude Managed Agents session.

The starting point is the Sessions page, `platform.claude.com/sessions`. The workspace picker in the sidebar must show the workspace that holds the tunnel. After clicking **Create session**, the developer opens the **Agent** dropdown menu, selects **Create new agent**, and types a name in the **Name** field. Picking one of the wholesaler's existing agents would not work, since this dialog box adds MCP servers to new agents only. Once the server is added and an environment selected, clicking **Create session** in the dialog box saves the agent and opens the session.